**The builder/deployer question in the AI Governance plugin's cold-start interview**

The `cold-start-interview` skill of the AI Governance plugin (`ai-governance-legal`), in Anthropic's claude-for-legal repository, interviews a legal team to learn its AI governance practice. One of its listed failure modes is letting the user skip the builder/deployer question, which asks whether the company builds AI products or deploys AI tools. The skill instructs Claude to get an answer because the plugin's skills work differently depending on it. When the user replies "both," Claude is told to get specific about which side creates the larger governance obligation right now.